Files in a session volume can't be copied out by way of a container once Docker's disk is full. On a Linux host running self-hosted Claude Managed Agents with Docker Compose, archive them directly from the volume's mountpoint onto another disk:

```bash
(umask 077 && sudo tar \
  -C "$(docker volume inspect -f '{{.Mountpoint}}' <volume-name>)" \
  -cf - . > <file-on-another-disk>)
```

This copy is optional, but it has to happen before the deletion. The command that frees the space, `docker volume rm <volume-name>`, destroys the volume's files with no way to get them back.